**Q: Reviewing a pull request. One Managed Agents credential call passes a vault ID first and the next one passes a credential ID first. Is that a bug?**

It's correct. In the Anthropic Java SDK, the two beta calls for Claude Managed Agents vault credentials position their IDs differently. Creating a credential takes the ID of the vault that will hold it as the first argument. Updating takes the ID of the existing credential first, and the vault ID moves into the `CredentialUpdateParams` builder as `.vaultId(...)`.

```java
var credential = client.beta().vaults().credentials().create(vault.id(), createParams);

client.beta().vaults().credentials().update(credential.id(),
    CredentialUpdateParams.builder()
        .vaultId(vault.id())
        .auth(newAuth)
        .build());
```

When reviewing, check that the update call leads with `credential.id()` and that `.vaultId(vault.id())` appears on its builder.